A new study coordinator has a patient who just signed the consent form, but screening results are still pending. He asks whether he can assign the treatment group now, and who is allowed to see the assignment list. A protocol drafted with Anthropic's clinical-trial-protocol skill, from the anthropics/healthcare repository, is meant to settle both points in Section 6.4 when the trial is randomized. The skill places randomization after consent and eligibility confirmation and before the first dose, so this patient would wait until eligibility is confirmed. Claude is also asked to state who performs randomization: an independent statistician, a central randomization service or the pharmacy. The randomization codes are to be sealed and stored securely, with access restricted to authorized unblinded personnel only.